# Decision Guide: Which Grader Fits Which Criterion?

When evaluating a prompt for Claude, a grader is the component that scores the model's output. Claude Academy's Claude with Amazon Bedrock course describes three main types: code graders apply custom logic, model graders ask another AI model to assess quality, and human graders have people review and score by hand.

**Settle the criteria first.** Clear evaluation criteria come before implementing any grader. A prompt that generates code might be held to these three:

| Criterion | What it demands | Grader that suits it |
|---|---|---|
| Format | Only Python, JSON or regex comes back, without explanation | Code |
| Valid Syntax | The produced code is syntactically valid | Code |
| Task Following | The response directly addresses the user's task with accurate code | Model |

Task following goes to a model grader because that type of grader is flexible enough to assess it.

**Can a program check it?** Choose a code grader. Typical uses are length checks, tests for words that must or must not appear, syntax validation for JSON, Python or regex, and readability scores. Whatever the logic is, it only has to return a measurable signal when it runs.

**Is maximum flexibility worth the effort?** Choose human graders. People are useful for judging depth, relevance, conciseness, comprehensiveness and general response quality. Expect the review to consume a lot of time and to be tedious.

**Are two versions being compared?** Both model graders and human graders can compare two versions.